Grouped bar charts with many groups rely on a large set of colors to carry their meaning, and Claude occasionally has trouble with charts built that way. The Claude Cookbook flagged this weakness on March 3, 2024, in a recipe that sends chart PDFs to `claude-sonnet-5-5` through the Claude API. Its remedy is an added first step in the prompt: before answering the question, Claude is asked to name the graph's colors as HEX codes. That step can raise the accuracy of the answer that follows.